ACME Travel, the travel example in anthropics/commerce-agents, can be started piece by piece. First run `npm ci` in `examples/`. Then start the API with `uvicorn` on port 8001 and run `npm run dev` in each web app's folder: the storefront comes up on port 3001 and the merchant portal on port 3101.

```bash
uvicorn travel.api.main:app --app-dir examples --reload --port 8001
(cd examples/travel/storefront-web && npm run dev)     # :3001
(cd examples/travel/merchant-web && npm run dev)       # :3101
```